**`mcp_server_name_invalid` in the Anthropic Java SDK**

`mcp_server_name_invalid` is an API error code that the Anthropic Java SDK (anthropic-sdk-java) added in version 3.21.0, released on 2026-12-10. It was one of the two features in that release. The other concerned spend limits: version 3.21.0 began to report automatic approvals of spend-limit increases.